**Q: We run Claude Code in VS Code with telemetry off, and half the team is on Bedrock. Can Claude see our open tabs or our recent terminal commands?**

The answer differs by tool. Claude Code 2.1.353 (December 18, 2026) changed two of Claude's tools in VS Code:

- The tool for listing your open tabs now also works with telemetry off, and also on Bedrock, Vertex and Foundry.
- The tool for reading recent terminal commands now also works with telemetry off.

So turning telemetry off no longer rules out either tool. For your teammates on Bedrock, only the open-tabs tool was extended to their provider. That release did not extend the terminal-commands tool to Bedrock, Vertex or Foundry.